A customer who is late on one invoice but settled every earlier invoice on schedule gets the score `good-payer` and a Gentle tone in a worked example from Anthropic's Small Business plugin. The fictional case is a USD 1,200 bill to Acme Corp, 18 days overdue, with 5 of 5 previous invoices paid on time. It appears in the invoice-chase skill's reference file titled "Gentle Reminder — Good Customer Example", kept in the anthropics/knowledge-work-plugins repository.